**Q: How many people can we put on Claude's scientist plan, and can we pay yearly?**

A group on the Claude Team plan for scientists can hold from 1 to 25 seats. If your group needs more than 25, Anthropic asks you to contact it. Annual billing is available: $0 per Standard seat, or $180 per Premium seat, which matches the $15 monthly Premium rate over twelve months. Both figures are promotional prices for verified research groups. They apply for 12 months from sign-up, exclude applicable tax, and are confirmed after verification, since availability is limited.